**Decision guide: picking a first loop in Claude Code**

Delba de Oliveira and Michael Segner, writing on June 30, 2026 in "Loop engineering: Getting started with loops," suggest starting from the work you already do. Pick one task where you are the bottleneck, then ask which piece of it you could hand off. A loop here means an agent repeating cycles of work until a stop condition is met.

**Is a loop needed at all?** The authors note that smaller tasks don't need multiple agents or loops, and that some tasks can use cheaper and faster models. Choose the primitive (the Claude Code building block) and the model that fit the job.

**Can you write the verification check?** Handing off the check is what marks a turn-based loop, where each prompt you send starts a cycle. It suits times when you are exploring or deciding, and the tool to reach for is a custom verification skill.

**Is the goal clear enough?** If you can state a verifiable exit condition, consider `/goal`.

**Does the work arrive on a schedule?** In a time-based loop you hand off the trigger. It fits work that happens outside your project on a schedule, and its tools are `/loop` and `/schedule`. The article gives this example:

```
/loop 5m check my PR, address review comments, and fix failing CI
```

Because `/loop` runs on your computer, it stops if you turn the computer off. Creating a routine with `/schedule`, a research preview at the time of the article, moves the loop to the cloud.

After choosing, run the loop, observe results such as where it stalls or over-reaches, and iterate on it.